**Why does Linear show up twice in examples of adding an MCP server to an existing session? Looks redundant.**

The two entries do different jobs. In Claude Managed Agents, the `mcp_servers` entry gives the server's name and URL, while the `mcp_toolset` entry in `tools` refers to that server through a matching `mcp_server_name`. In Python, on an `idle` session:

```python
client.beta.sessions.update(
    session.id,
    agent={
        "tools": [
            {"type": "mcp_toolset", "mcp_server_name": "linear"},
        ],
        "mcp_servers": [
            {"type": "url", "name": "linear", "url": "https://mcp.linear.app/sse"},
        ],
    },
)
```

As written, this leaves Linear as the only entry in each array, because both arrays are full replacements. List everything else that the session should keep, including the toolset's `default_config` and `configs` and each custom tool's `permission_policy`.